**Q: I'm building an undo button on top of the TypeScript Agent SDK. Can I always get a file's old contents after the `Write` tool overwrites it?**

Not in every case. The `Write` tool's result type, `FileWriteOutput`, carries the previous content in `originalFile` when the write is an overwrite. The exception is previous content larger than about 10 MB. Claude Code then skips the diff and returns `originalFile` as null and `structuredPatch`, the array of diff hunks, as empty.

A newly created file shows the same two values, because `originalFile` is null and `structuredPatch` is empty there too. Your undo logic therefore has to handle a null `originalFile` both for new files and for overwrites of very large ones.